Months before anyone at the newsroom adopted infrastructure as code, an editor was added to a Workspace by hand. Luis, the systems engineer now moving everything into Terraform, wants that existing membership brought under management. The Anthropic Terraform provider (`anthropics/anthropic`, public beta software) supports import for its `anthropic_workspace_member` resource, which represents a user's membership in a Workspace.

The import ID has two parts joined by a slash, with the workspace ID first and the user ID second. With the `terraform import` command it looks like this:

```shell
terraform import anthropic_workspace_member.example_workspace_member '<workspace_id>/<user_id>'
```

Luis substitutes the newsroom's actual Workspace ID for `<workspace_id>` and the editor's User ID for `<user_id>`. If his resource block has a name other than `example_workspace_member`, he uses that name in the address.